Offering Claude a tool from Go requires a wrapper: a bare `ToolParam` cannot be placed in the request's `Tools:` slice. Both your own tools and the tools Anthropic defines are wrapped in the same union type, which the Anthropic Go SDK names `anthropic.ToolUnionParam`. Custom tools use the form `anthropic.ToolUnionParam{OfTool: &t}`, and each Anthropic-defined tool uses the `Of*` field that corresponds to it.

```go
addTool := anthropic.ToolParam{
    Name:        "add",
    Description: anthropic.String("Add two integers"),
    InputSchema: anthropic.ToolInputSchemaParam{
        Properties: map[string]any{
            "a": map[string]any{"type": "integer"},
            "b": map[string]any{"type": "integer"},
        },
    },
}
tools := []anthropic.ToolUnionParam{{OfTool: &addTool}}
```